Diego has been starting each new Model Context Protocol test by duplicating an old file and renaming things by hand. Now his accepted proposal, number 1234, needs a test of its own.

SEP-2484 (created 2026-03-27, Final) specified a scenario scaffolding tool for starting this work in the MCP conformance repository. A scenario is the TypeScript set of checks that covers the normative requirements of a SEP, a protocol proposal. The command takes the SEP number:

```bash
npx @modelcontextprotocol/conformance new-scenario --sep <number>
```

For Diego that becomes:

```bash
npx @modelcontextprotocol/conformance new-scenario --sep 1234
```

The tool, together with the structured traceability file format, was to be added to the conformance repository before SEP-2484 itself reached `Final`. Because SEP-2484 is kept as a historical record of the accepted design, changes made after its finalization are not reflected in it.